Sometimes Anthropic's check of an External Key (the customer-managed encryption key configuration named in `external_key_id`) runs out of time during a Create Workspace call to the Claude API. The request to `POST /v1/organizations/workspaces` is then refused with a 400 status. A short pause followed by resending is the right response. A client can recognize this case by the `error.details.error_code` value `external_key_validation_timed_out`.